A freelancer adds a "reopen conversation" list to his project-notes app, which uses the TypeScript Agent SDK. Clicking certain entries fails, and his app deletes every entry that fails, including conversations that turn out to be still running.

Claude Code distinguishes the two cases in `startup_failure_reason`, a result message field available in Agent SDK v0.3.274 or later. `session_held_by_background` means the conversation to resume or continue is running as a background session. `resume_target_not_found`, which requires Agent SDK v0.3.334 or later, means Claude Code found no conversation to load for the session ID to resume.

His app should keep the entry and say it is busy in the background for the first value, and report a missing conversation for the second. Setting `CLAUDE_CODE_STARTUP_FAILURE_RESULTS` to `1` in the `env` option ensures the result arrives for every reason.